# Worked Example: A Comps Analysis with Claude for Financial Services

An analyst who has been granted access to Claude for Financial Services Skills (a research preview with waitlist sign-up) wants to benchmark a company she knows well against its peers.

**The tool.** The comps analysis Skill compares a target company with selected peers, drawing on public and private company data. Its peer benchmarking tables hold valuation multiples and operating metrics that auto-refresh with live data. FactSet, CapIQ or Daloopa are the suggested sources for public company fundamentals, and PitchBook is suggested for private company fundamentals and M&A transactions.

**The prompt.** The spreadsheet has to match how her team reads it, so she names the skill and describes the shape of the output:

```
Build a comps analysis for [company] with five public peers. Include valuation multiples and operating metrics for each peer, and a short write-up of the peer selection rationale. Please use the comps analysis skill.
```

**The result.** Claude returns an Excel spreadsheet of peer financial data and valuation multiples, together with a written analysis covering why the peers were selected and what the key insights are.

**The check.** She reviews it as she would a new analyst's first draft. She picks three multiples and traces each to the underlying fundamentals; two or three is the recommended number. She then reads the peer rationale against the five names she would have picked. One peer is not one she would use, and one multiple doesn't tie out.

**The revision.** Replacing a peer or resetting an assumption is a normal part of the first pass, since the Skill drafts and the analyst judges. She points out the multiple that doesn't tie out, names the peer she prefers, and asks Claude to revise.